Screening, in a non-promptable Claude offering (one whose product enforces its limits), is a check performed by a lightweight model. It runs in both directions, covering what end customers send and what Claude returns, and the product declines anything that falls outside the task. For the input side, Anthropic's guide "Mitigate jailbreaks and prompt injections" shows how to check what end customers send.